**When Claude for Outlook accepts none of a connection's model IDs**

Outlook may know a connection's model IDs, taken from the Claude models a gateway lists, the ID typed on the "Enter model name" screen, or default-named Microsoft Foundry deployments, and reject them all. Two signals can reveal this, though their absence doesn't rule it out. A 400, 401, 403, or 404 error may include a Learn more link opening Model availability. A 400, 401, or 403 error may add: "If this keeps happening, tell your administrator that Claude for Outlook needs Opus 4.7 or later, or Sonnet 5 or later."